An engineering manager counts his team's Claude Code use by asking people in standup, and his cost-center labels keep drifting without his noticing. He wants a chart fed by actual events.

The Compliance API feed, `GET /v1/compliance/activities`, records Claude Code sessions, where a session is one coding interaction with Claude. The `activity_types[]` values he needs are:

- `ccr_session_created` when a session is created
- `ccr_session_deleted` when it is deleted
- `ccr_session_updated` when its settings change
- `ccr_session_tags_updated` when tag values are set, changed or removed

Labels on recurring work use another type. A Claude Code routine, which the apps also call a scheduled task, reports its tag changes as `ccr_routine_tags_updated`. He includes both tag types to catch label drift, and he pages until `has_more` is `false` before totaling.